Noor writes product documentation in a repository and uses Claude Code for long editing sessions. Her team has detailed guidance on how tutorials should be structured. She wants Claude to draw on that guidance from the first outline to the final polish, in the same conversation where she gives feedback.

A skill suits this better than a subagent. In Claude Code, a skill is task-specific expertise whose instructions join the existing context when it activates. Skills are the right choice when the goal is to enhance Claude's knowledge for the current task and the expertise applies throughout a conversation.

A subagent would instead take a task into a separate context, isolated from the main conversation, and return results. Noor isn't handing work off. She writes the tutorial guidance as a skill, and it activates when Claude matches her request for tutorial help to it.